**Matching Message Batch answers to requests in Ruby**

*I sent a Claude API Message Batch from Ruby and planned to zip my input array with the results. First in, first out, right?*

No, that would pair inputs with the wrong answers. Message Batch results in the Claude API Ruby SDK arrive in any order, so an entry's position says nothing about which request produced it. Use `custom_id`, the label you attach to each request when creating the batch. Every result entry exposes it as `entry.custom_id`, so build a hash keyed on it:

```ruby
by_id = {}
client.messages.batches.results_streaming(batch.id).each do |entry|
  by_id[entry.custom_id] = entry.result
end

by_id["request-1"]
```

After that, look up each input's result by its ID.